**Q: How do I test whether auto mode's server-side classifier review works for sessions on our Claude Code self-hosted fleet?**

Run a test session and read the runner's log. You need Claude Code v2.1.341 or later both on the runner and in the session. Self-hosted environments are in public beta on Team and Enterprise plans.

1. Start one runner yourself as the only runner in a test environment, set up like the runners in your fleet.
2. At claude.ai/code, start a session in that test environment and select **Auto** in the mode dropdown.
3. Ask Claude to run a shell command that writes a file, such as:

```bash
touch /tmp/auto-mode-check
```

4. Search the runner's stdout or its `--log-file` file for `auto mode server check`.

If each matching line for the session ends in `on`, the session reports that the review reached it.